**Walkthrough: the life of a one-turn reminder in the Claude Messages API**

A travel agent built on Claude Opus 5.6 wants a brief reply on one turn only. It uses a turn-scoped system message, which stops rendering when the next user message arrives. The request sends `mid-conversation-system-clear-at-2026-08-21` in the `anthropic-beta` header.

```json
[
  {"role": "user", "content": "Which of these hotels has a pool?"},
  {"role": "system", "content": "Answer in two sentences.", "clear_at": "next_user_message"}
]
```

**Writing it.** Only text fits in this message. Adding `tool_addition` or `tool_removal` blocks, `output_config` or `cache_control` returns a 400 error. The text must also be the operator's own. Pasting a fetched hotel page here would hand that page operator-level authority, because Claude Opus 5.6 follows system content as operator instructions. Fetched pages, retrieved documents and raw tool output stay in `tool_result` blocks, alongside the usual jailbreak and prompt-injection mitigations.

**Pairing it.** An effort change on the same turn needs a separate `role: "system"` message without `clear_at`. Once the two sit back to back, the API judges their placement together. The reminder carries content, so the whole pair must obey the placement rules for content: here it follows a `user` turn and ends the array.

**Keeping it.** Claude replies, the traveler writes again, and the reminder is now cleared. It adds no input tokens, but it stays in `messages` exactly as first sent, byte-for-byte, on all later requests. Code that prunes old reminders or regenerates them with a new timestamp breaks this rule.